**Design note: matching Claude Code's built-in output styles to four teammates**

Claude Code offers four built-in output styles beyond its Default: Proactive, Concise, Explanatory and Learning. An output style is a set of instructions governing Claude's role, tone and response format in every response of a session, and anyone whose needs aren't met by these can write a custom one. This note records which built-in style suits each person on a small team.

**Mara, clearing a backlog of small tasks: Proactive.** She wants Claude to keep going through routine decisions. With this style Claude starts implementing on receipt of a task, makes reasonable assumptions instead of pausing, and enters plan mode only when she asks for a plan. She accepts that she'll redirect it when an assumption is off, which she can do whenever she likes.

**Tomas, who finds default responses too long: Concise.** The outcome or answer comes in the first sentence. Preamble, narration and recap are dropped, and a simple question gets one to three sentences. The engineering is no less thorough than in Default, and requested explanations and safety-related content such as error reports stay at full length.

**Priya, new to the repository: Explanatory.** Tasks get done as in Default, with brief reasoning added in blocks labeled `Insight`, placed in the conversation before or after the relevant code.

**Jonah, who wants coding practice: Learning.** Claude explains its choices and hands him small pieces of code to write himself, so he practices while the task still gets completed.